**Team convention: how we write Claude API beta names in our repositories**

A beta name is the string that enables an experimental Claude API feature. We pass it in the `anthropic-beta` header for raw HTTP calls and in the `betas` list for Python SDK calls. These rules apply to both.

**Rule 1: paste, never retype.** Take the name from the feature's documentation and keep all of it. The trailing date is part of the name, and the API answers an invalid name with a `400` error.

```http
anthropic-beta: context-management-2025-06-27
```

**Rule 2: store one literal string.** Don't assemble a name from a feature variable and a date variable. Names typically look like `feature-name-YYYY-MM-DD`, a hyphenated feature name followed by the beta's release date, but that shape is a tendency and carries no guarantee.

```python
CONTEXT_EDITING_BETA = "context-management-2025-06-27"

client = Anthropic()

response = client.beta.messages.create(
    model="claude-opus-5-6",
    max_tokens=1024,
    messages=[{"role": "user", "content": "Hello, Claude"}],
    betas=[CONTEXT_EDITING_BETA],
)
```

**Rule 3: no lint rule enforces the pattern.** A check that demands a year, month and day suffix could block a documented name that departs from the convention, and it would pass an invented name that happens to fit. The documented name is the only standard.

**Rule 4: don't "fix" a correct name after a `400`.** When our organization lacks access to a beta, the Claude API sends the same `400` error that it sends for an invalid name. If the string matches the documentation, leave it alone and find out whether the organization has access to that beta.